**Q: Where does the TypeScript Agent SDK read settings files from, and which one do my teammates see?**

The `SettingSource` type names the filesystem-based configuration sources the SDK can load settings from:

```typescript
type SettingSource = "user" | "project" | "local";
```

`'user'` refers to your global user settings, stored in `~/.claude/settings.json`. `'project'` is `.claude/settings.json`, the shared project settings kept under version control, so that is the file for anything the team should have in common. `'local'` points to `.claude/settings.local.json`, which holds local project settings and is gitignored when Claude Code saves a setting to it. You choose among them by listing these values in the `settingSources` option of `query()`.